One copy of a parking-garage signage writer runs in Kubernetes and another on a virtual machine, and its developer wants to look inside the identity token of each from a laptop. The tokens are JWT-SVIDs, issued by Idira Secure Workload Access (SWA) and exchanged for Claude API access through Workload Identity Federation.

To see what SWA issues a workload, decode the JWT-SVID where that workload runs. For the Kubernetes copy, use `kubectl exec` in the application container. For the VM copy, and equally on bare metal, run the decoding command as the workload's user. Either `jq` on spiffe-helper's token file or a short Python script with py-spiffe can print `iss`, `sub`, `aud` and the lifetime.

Never paste the token into a web-based decoder, because a JWT-SVID is a live credential.